A site crawler exposed through a Model Context Protocol (MCP) server keeps discovering new links as it goes. Its author reports a percentage, and each time more pages turn up the figure drops from 70 back to 40. When nothing new finishes, he resends the same number as a sign of life.

Both habits break a rule of MCP progress notifications, the `notifications/progress` messages a server sends about a running request. In specification version 2026-07-28, the `progress` value MUST increase with each notification, even if the total is unknown. A falling value is not allowed, and neither is a repeated one. A running count of crawled pages fits the rule: he sends a `progress` of 12, then 30, then 55, each higher than the last. Because the final number of pages is unknown, the server may omit the optional `total` value.